**Adjusting an agent's reachable sites without starting a new session**

Partway through a Claude Managed Agents session, an agent may need a different set of reachable sites. A new session is not required for this. Wait until the session is idle, then update its tools, and the rest of the session runs under the new restrictions. The fields to change are `allowed_domains` or `blocked_domains` on the `web_search` and `web_fetch` entries of the agent toolset. The Managed Agents API is in beta.